No importable input type exists for the `StructuredOutput` tool in the TypeScript Agent SDK, and the reason is that its schema varies: Claude Code derives it from whatever schema was given to `outputFormat`. For built-in Claude Code tools with fixed input schemas, ready-made types like `GrepInput` and `FileEditInput` make tool handling type-safe. They are exported from `@anthropic-ai/claude-agent-sdk/sdk-tools`.

```typescript
import type { FileEditInput, GrepInput } from "@anthropic-ai/claude-agent-sdk/sdk-tools";
```